`GoogleCloudBackend` is the beta backend of the Anthropic Java SDK for Claude Models on Google Cloud (Anthropic managed). Its artifact is `com.anthropic:anthropic-java-google-cloud`, added beside the base `anthropic-java` dependency. Create it with `GoogleCloudBackend.builder()` or `GoogleCloudBackend.fromEnv()`. The second option reads `ANTHROPIC_GOOGLE_CLOUD_WORKSPACE_ID`, `ANTHROPIC_GOOGLE_CLOUD_PROJECT` and Google Application Default Credentials.

```java
AnthropicClient client = AnthropicOkHttpClient.builder()
    .backend(GoogleCloudBackend.fromEnv())
    .build();
```